A news-digest service uses Claude Platform on AWS, and its summarizing agent needs to run scripts on the company's own compute. The developer has the worker ready, meaning the process that claims queued sessions and executes tool calls, but hasn't decided how it proves its identity.

Claude Managed Agents (beta) gives a self-hosted worker on Claude Platform on AWS two options. It can authenticate with AWS IAM (SigV4), or it can use an API key generated in the AWS Console. An environment key from the Claude Console is not a third option, because those keys don't work on this platform.

For permissions, attach the `AnthropicSelfHostedEnvironmentAccess` managed policy to the IAM principal that the worker runs as. The same principal also needs `sts:GetWebIdentityToken` and `sts:TagGetWebIdentityToken`, granted through a policy of your own.